**Does your agent need memory? That can settle the environment choice**

Dependence on memory stores can decide where an agent runs before any other factor is weighed. In Claude Managed Agents (beta), two platforms limit memory stores to sessions whose sandbox Anthropic runs: Claude Models on Google Cloud (Anthropic managed) and Claude Platform on AWS. If you host the sandbox yourself on either one, the session has no access to memory stores. The option to pick for such an agent on those platforms is the cloud environment, which is also the default.